**My test job finished. How do I get the output back to Claude when I already answered the call with "running"?**

With async tools on the Claude API, you send a late result, meaning a result for a call you answered earlier. Add a `tool_result` block to your next `user` message and give it the `tool_use_id` of the original call. A final result needs no `status` field.

In this example, `toolu_02` is Claude's call to the wait tool and `toolu_01` is the slow test run. One message answers the wait call and delivers the final output:

```json
{
  "role": "user",
  "content": [
    { "type": "tool_result", "tool_use_id": "toolu_02", "content": "A result arrived." },
    {
      "type": "tool_result",
      "tool_use_id": "toolu_01",
      "content": "227 passed, 1 failed: test_login"
    }
  ]
}
```